**Tradeoff levers on Claude Platform**

Tradeoff levers exchange cost for intelligence, moving a workload along the cost-to-intelligence frontier. The group consists of model choice, effort, output caps and session budgets, an elapsed-time clock, and multimodel architectures. They differ from free wins such as prompt caching, which cut spend without touching quality. Three of the choices, namely the model, the effort level and the architecture, can be made separately for each request.